# Worked Example: Fetching Meeting 123456789 with getMeetingDetails

The partner-built Zoom plugin in anthropics/knowledge-work-plugins includes a guide, "Meeting Details with Event Subscription", with a sample function for reading one meeting from the Zoom REST API. The function takes a meeting ID and a valid OAuth access token and makes the call with the axios library.

```javascript
const axios = require('axios');

async function getMeetingDetails(meetingId, accessToken) {
  try {
    const response = await axios.get(
      `https://api.zoom.us/v2/meetings/${meetingId}`,
      {
        headers: {
          'Authorization': `Bearer ${accessToken}`
        }
      }
    );

    const meeting = response.data;

    return {
      id: meeting.id,
      uuid: meeting.uuid,
      topic: meeting.topic,
      type: meeting.type,
      status: meeting.status,
      start_time: meeting.start_time,
      duration: meeting.duration,
      timezone: meeting.timezone,
      host_id: meeting.host_id,
      host_email: meeting.host_email,
      join_url: meeting.join_url,
      password: meeting.password,
      settings: meeting.settings
    };
  } catch (error) {
    if (error.response?.status === 404) {
      throw new Error(`Meeting ${meetingId} not found`);
    }
    if (error.response?.status === 401) {
      throw new Error('Invalid or expired access token');
    }
    throw error;
  }
}
```

Consider the call `await getMeetingDetails('123456789', accessToken)`. The function sends a GET request to `https://api.zoom.us/v2/meetings/123456789` and places the token in an `Authorization: Bearer` header.

When the request succeeds, the caller receives an object with thirteen fields copied from Zoom's response: `id`, `uuid`, `topic`, `type`, `status`, `start_time`, `duration`, `timezone`, `host_id`, `host_email`, `join_url`, `password` and `settings`. The guide's usage lines print three of them, namely `meeting.topic`, `meeting.join_url` and `meeting.host_email`.

A failure follows one of three paths. An HTTP 404 becomes an error reading "Meeting 123456789 not found". An HTTP 401 becomes "Invalid or expired access token". Any other error is rethrown unchanged, so the calling code has to handle it.